`tools` is where a Messages API request declares an advisor, a higher-intelligence model that the request's executor model (the top-level `model`) can consult mid-generation. The entry has type `advisor_20260301` and its own `model` field. This fragment shows only those two fields of the tool definition:

```json
{"type": "advisor_20260301", "model": "claude-opus-5-5"}
```

The feature is in beta and needs the `advisor-tool-2026-03-01` header. This tool definition also takes `max_uses`, `max_tokens` and caching options, none of which exist for the advisor in Claude Managed Agents.